Error-handling code that assumes scripts remain open after every exhausted retry will be wrong in some Claude Managed Agents (beta) sessions with async tools. A thread that isn't allowed to use its model or to run has its scripts ended and their calls closed by the server. A subagent's thread gets the same outcome when the Messages API can't accept a file, URL, document, or image, while the primary thread treats that as a stop. Each of these script-ending cases arrives as an `exhausted` error: a `session.error` event whose `retry_status` has the type `exhausted`.